To attach a workspace to a service account in a Claude API organization, send a `POST` to that service account's workspaces path. An Admin API key will not work here; the request must be authorized with an OAuth access token carrying the `org:admin` scope.

```
POST /v1/organizations/service_accounts/{service_account_id}/workspaces
```

In the beta API reference, this operation is called Add Workspace To Service Account.